**Quick cURL test from my laptop. What goes after `Bearer`, and can I reuse it next week?**

For Claude Models on Google Cloud (Anthropic managed), the value is a Google access token from Application Default Credentials (ADC), Google's mechanism for finding the credentials of the calling identity. If the gcloud CLI is installed on the machine, this command prints one:

```bash
gcloud auth application-default print-access-token
```

Send the output in the `Authorization: Bearer` header. For local development, set up ADC first with `gcloud auth application-default login`.

Don't plan on reusing it. These access tokens are short-lived, so run the command again whenever you need a token instead of saving the old one. This manual step is for raw HTTP calls; the SDK client gets its token from ADC on its own.